**Two places to edit before a hosted agent can fan out in the background**

Giving a Claude Managed Agents (beta) agent the ability to run many agents in phases involves one edit on the agent and one on the session. On the session side, `sessions.create()` gets a `budget`, since every agent taking part in a run spends tokens. On the agent side, the `multiagent` field takes this value:

```json
{"type": "multiagent_20261001", "workflows": {"type": "enabled"}}
```

The result is dynamic workflows. Claude Code uses the same phrase for its own feature, built on its `Workflow` tool, which has no connection to this configuration.